`cleanup` is the method of the Python tutorial client for the Model Context Protocol (MCP) that closes the connection and shuts down the server subprocess. `main` calls it in a `finally` block, so it also runs after an error:

```python
client = MCPClient()
try:
    await client.connect_to_server(sys.argv[1:])
    await client.chat_loop()
finally:
    await client.cleanup()
```

The pattern follows the resource management practice for MCP clients: hold the connection open for as long as the server is needed, and always close it.